`meeting:master` is the Zoom classic OAuth scope for viewing and managing a sub account's user meetings. The Zoom plugin's scope reference in anthropics/knowledge-work-plugins lists APIs under it for creating, getting, listing, updating and deleting meetings. It also includes updating meeting status, listing past meeting instances, using in-meeting controls, getting a meeting's token, getting the meeting invitation, and creating a meeting's invite links.